**`Message#parsed_output` (Anthropic Ruby SDK)**

`parsed_output` is a convenience method on the `Message` object in the Anthropic Ruby SDK. It applies to structured outputs, where the `output_config` parameter tells Claude which schema to follow. When `output_config` is used, the SDK automatically parses the response and validates it against your model class. The method then returns either the parsed model instance or `nil`, so calling code should allow for both results.

```ruby
# message came from anthropic.messages.create(..., output_config: {format: MyModel})
message.parsed_output  # Returns the parsed model instance or nil
```